**I assumed the Zoho Desk plugin for Claude is read-only and can only look tickets up. Is that correct?**

No, it is not read-only. The Zoho Desk plugin in the Claude marketplace provides MCP tools, the named operations a plugin offers to Claude, that cover creating, reading, updating and deleting support tickets. A new ticket comes from createTicket, and an existing one is changed with updateTicket. Reading is handled by a pair of tools, getTickets in the plural and getTicket in the singular. Removal has its own tool, deleteTicket. Of these five ticket tools, two retrieve tickets and the other three create, update or delete them.